**One archive or many mounts? Choosing how to deliver a folder to Claude Managed Agents**

A game studio wants an agent to audit a folder of Rust sources, design notes and sprite binaries. Claude Managed Agents (beta, header `managed-agents-2026-04-01`) lets it upload files with the Files API and mount them in the session's sandbox. On Amazon Bedrock, sessions get files without the Files API, so this guide covers the other platforms.

**Format does not decide the question.** The agent can work with any file type. That includes source code (`.rs`, `.py`, `.js`, `.ts`, `.go` and others), documents (`.txt`, `.md`), and binary files, which it processes with appropriate tools.

**Mount files one by one when only a handful matter.** Each entry in `resources` can carry a nested `mount_path`, and missing parent directories are created automatically. A `mount_path` of `/src/main.py`, for instance, yields `/mnt/session/uploads/src/main.py` along with its `src` directory. The studio could write this in Python:

```python
resources = [
    {"type": "file", "file_id": "file_abc123", "mount_path": "/src/physics.rs"},
    {"type": "file", "file_id": "file_def456", "mount_path": "/notes/design.md"},
]
```

The files are then readable at `/mnt/session/uploads/src/physics.rs` and `/mnt/session/uploads/notes/design.md` with no extraction step.

**Mount an archive when the folder is large or already compressed.** A session supports a maximum of 500 files, so a folder of 900 assets cannot be mounted individually. A `.zip` or `.tar.gz` needs no unpacking before upload, because the agent can extract it using bash:

```python
resources = [
    {"type": "file", "file_id": "file_ghi789", "mount_path": "/game.tar.gz"},
]
```

**Combine the two when a brief accompanies the bulk.** The studio can mount the assets as one archive and place the audit instructions beside it as `/notes/brief.md`.